`initial_events`, the list of events supplied when creating a session in Claude Managed Agents (beta), determines whether work begins right away. With at least one event in the list, the create call itself starts the agent loop, and the session (an agent instance within an environment) is created directly in the `running` status. No further request is required. An empty list has the same effect as omitting the field.